A task budget on the Claude API should be set once, on the first request of the task. Changing it mid-task invalidates the prompt cache, the stored request prefix that later requests reuse. A task budget is a token budget that the model sees and uses to pace itself; it is a beta feature with a streaming requirement and is not available on every current Claude model. Choose the value before the task starts and leave it unchanged until the task ends.